According to the ncr-writeup skill in Anthropic's Claude for Manufacturing plugin, the requirement citation in a nonconformance report (NCR) has four parts: "the document, the locator inside it, the characteristic, and the stated value." The locator is the exact place within the document, such as a section or clause number. The skill treats a citation that lacks it as unusable, since a remark like "it's on the drawing somewhere" forces the next reader to do the search over again.